**Budgeting for reasoning that is sent back**

A cost estimate for a Claude API conversation that combines thinking with prompt caching comes out too low if it counts only user messages, tool definitions and tool results. Claude's earlier reasoning can also sit in the cached content, and reading it from the cache adds to the input tokens shown in usage metrics. The items to add to both the cost calculation and the token budget are the cached thinking blocks.